For an internal accounting bot, a developer wants to send one request about a folder of expense reports and watch progress live until the agent replies. Her first draft sends the request and connects afterwards.

Claude Managed Agents (beta) delivers progress on the session's event stream, including the events of workflow runs, the background programs in which the agent runs many agents. In the Python SDK the order is the reverse of her draft: open the stream, send the `user.message` inside it, then loop over events and match on `event.type`. Here `client` is the SDK client and `session_id` identifies an existing session.

```python
with client.beta.sessions.events.stream(session_id) as stream:
    client.beta.sessions.events.send(
        session_id,
        events=[
            {
                "type": "user.message",
                "content": [
                    {"type": "text", "text": "Which reports in /expenses lack a receipt?"},
                ],
            },
        ],
    )
    for event in stream:
        match event.type:
            case "workflow_run.created":
                print(f"Run started: {event.name}")
            case "session.status_terminated":
                break
```

A full loop adds a `session.status_idle` case that decides when the work is done.